`limited` networking in a Claude Managed Agents (beta) environment comes with an `allowed_hosts` list, and that list also governs two agent tools: `web_search` and `web_fetch`. This reach is specific to the `limited` mode. An environment set to `unrestricted` networking puts no environment-level limit on either tool, and a self-hosted environment puts none on them either. Per-tool controls in the agent toolset are a separate mechanism from `allowed_hosts`.